Claude Cowork on web and mobile was being released in stages, Anthropic said in its claude.com changelog on July 7, 2026. The company described a rollout lasting several weeks. The Max plan came first in the order, and Anthropic said that more plans would follow. The entry announcing the rollout was labeled Beta.